**Q: We normalize all our security logs to a common open schema. Can Security posture events from Anthropic's Compliance API fit into that?**

If the schema is the Open Cybersecurity Schema Framework (OCSF), yes. Security posture events from the Compliance API Activity Feed can be mapped to OCSF, and Anthropic's documentation has a guide titled "Map Security posture events to OCSF."

The input to the mapping is the activity you read from `GET /v1/compliance/activities`, with type `org_security_control_attestation_updated`. It carries fields such as `id`, `created_at`, `actor`, `control`, `action` and `status`. To fetch these activities, you need a Compliance Access Key that covers the organization and has the `read:compliance_activities` or `read:org_audit` scope.